Mei maintains an open-source networking library on her own. She wants Anthropic's most capable models for validating reported vulnerabilities, but she assumes that Claude Mythos is reserved for large offensive security firms in a higher access level, so she hasn't applied for anything.

The Cyber Verification Program (CVP), Anthropic's program for verified security professionals, doesn't divide models that way. Every tier (Defense Access, Red Team Access, and Specialized Access) includes Claude Mythos, Opus, and Sonnet models, starting with Claude Mythos 5.2, Claude Mythos 5.1, Claude Opus 5.5, and Claude Sonnet 5.5. The tier determines how CVP adjusts the safeguards on those models.

As an individual, Mei can apply for Defense Access, which covers vulnerability triage and validation and names open-source maintainers among its audience. She needs a paid Claude plan or Claude Console with billing set up, plus a valid government-issued photo ID and a phone with a camera.